**Q: I understood that Zoom Meeting SDK apps lose tokenless access to external meetings on February 7, 2026. Is that the cutoff?**

No, that cutoff is March 2, 2026. The Meeting SDK Web error reference in the Zoom plugin (Anthropic's knowledge-work-plugins repository) gives two separate enforcement dates for OBF tokens, also called App Privilege Tokens.

From February 7, 2026, the rule covers only tokens that are actually sent: if an OBF token is provided, it must be valid, meaning not expired or malformed.

From March 2, 2026, an app cannot join external meetings without a valid OBF token or a valid ZAK token (a user's token, available from `/users/me/zak`). Anonymous joins to external meetings are blocked starting on that date.